# Email to the infrastructure lead: what engineering needs before the model switch

Hi Priya,

We plan to replace `claude-opus-5-5` with `claude-fable-5-2` in our Messages API services. Four items touch your area, listed in the order we need them.

**First, data retention.** Please check whether our organization has a legacy zero data retention (Legacy ZDR) arrangement. If it does, one of two things has to happen ahead of all other work: 30-day retention is enabled for the workspace, or our Anthropic account team confirms eligibility. Claude Fable 5.2 requires 30-day retention unless Anthropic expressly authorizes otherwise, and without it every Claude API request to the model returns a 400 `invalid_request_error`.

**Second, rate limits.** Claude Fable 5.2 has a rate limit of its own, separate from Claude Opus 5.5's, and its token limits are lower at each tier. Our peak load fits today, which doesn't prove it fits afterwards. Could you compare peak usage with the Claude Fable 5.2 limits before we shift production traffic?

**Third, the Microsoft Foundry workload.** For the jobs that need fast mode, Claude in Microsoft Foundry doesn't use the request parameter. For deployments hosted on Anthropic, fast mode has its own model ID. We need a `claude-fable-5-2-fast` deployment to send requests to, and we will leave `speed: "fast"` out of those requests.

**Fourth, budgets and alerts.** The default `effort` rises from `medium` on Claude Opus 5.5 to `high` on Claude Fable 5.2, so a request that omits it runs one level higher. We will set it explicitly, re-run the effort sweep on our evals, and review our inherited system prompts, skills and other instructions. You'll get fresh cost and latency baselines from us after that, so please hold any alert changes until then.

Thanks,
Sam